Before touching anything, the developer of a property-listing writer wants to know why each description takes so long to come back from the Claude API. Her first plan is to send a few hundred test requests and clock them.

That plan starts with the only source of evidence that costs money. Latency profiling on the Claude API draws on three sources, cheapest first. The application's own timing logs come first and are unbilled. The code is second and is also unbilled. A timed baseline run, meaning the current setup timed on real requests, comes last because it spends real API money.

She should read the logs and the request-building code first. If a baseline run is still needed, its expected cost gets estimated from token counts and current pricing, and the spend gets approved before anything runs.